**I'd like a GitHub helper agent in Python. What does the create call look like end to end?**

With Claude Managed Agents (beta), call `client.beta.agents.create` in the Python SDK, declare GitHub's Model Context Protocol (MCP) server, and list two toolsets: the built-in `agent_toolset_20260401` and an `mcp_toolset` for the server.

```python
agent = client.beta.agents.create(
    name="GitHub Assistant",
    model="claude-opus-5-6",
    mcp_servers=[
        {
            "type": "url",
            "name": "github",
            "url": "https://api.githubcopilot.com/mcp/",
        },
    ],
    tools=[
        {"type": "agent_toolset_20260401"},
        {"type": "mcp_toolset", "mcp_server_name": "github"},
    ],
)
```

The value `"github"` appears twice because `mcp_server_name` has to match the server's `name`. No token belongs in this call, since credentials come from a vault at session creation. On Amazon Bedrock, AgentCore Gateways replace server URLs.